A nurse educator at a teaching hospital prepares case reviews. She would like to type questions about a case, talk through ideas aloud, look up current information online, and sometimes hand Claude a deeper investigation. She asks the hospital's administrator which of these fall under the HIPAA agreement.

In Claude Enterprise these four activities correspond to Chat, Voice, Web Search, and Research. All four are covered as Eligible Services, meaning services included in Anthropic's Business Associate Agreement (BAA), under versions of the BAA accepted after 12/2/25.

The administrator has two things to verify. The organization's Primary Owner must have activated HIPAA compliance under "Data and privacy" in the organization settings and accepted the BAA, because a standard Enterprise plan has no coverage without that action. The accepted version must also be one accepted after 12/2/25.